A patent-search tool streams Claude's comparison of many filings into a side panel. Occasionally the text pauses, and after five silent minutes the request fails. The developer would like it to keep waiting.

In the Anthropic Java SDK, a stream that has started fails by default after 5 minutes with no data. That limit is changed by building a `Timeout` object with a read value and passing it as the `timeout` of the streaming request:

```java
Timeout.builder().read(Duration.ofMinutes(15)).build()
```

With this object, the stream can go 15 minutes without data before failing. A read value of `Duration.ZERO` means no limit, which suits a job that should never be cut off for silence. A plain `Duration` used as the `timeout` behaves differently: it covers the whole request and ends any stream that runs longer than that duration.